Business API Inbox for WhatsApp, the Claude marketplace plugin from IniTech Software (TimelinesAI), is intended for sales and support teams. It gives those teams a way to manage their TimelinesAI WhatsApp Business API inbox from Claude, including finding the chats that need a reply and then replying to, assigning or closing them.